**Q: Editing a Claude Tag Bundle Domain: full object or partial? Anything special when switching what it does?**

Partial. Update Bundle Domain in the Claude Tag API changes a Bundle Domain, the entry in a Bundle that allows or blocks requests:

```
POST /v1/organizations/claude_tag/bundles/{bundle_id}/domains/{domain_id}
```

The Bundle Domain keeps its identifier through the update. Any field you leave out stays unchanged, and the same rule holds for fields inside `match`, so omitting one of them leaves its current value in place.

There is one case that needs more than the changed field. A request that changes `action` must also send `ports`, `methods`, and `path_patterns`. Include all three whenever `action` changes.